When a JavaScript or TypeScript project is already under way and Convex needs to be brought in, three questions come up: how to install it, how to wire the client for the framework in use, and how to handle authentication. The Convex connector for Claude answers them with written instructions through one of its four tools, `add_convex_to_existing_project`.